The Agent Requirement Document (ARD) is the output of discovery sessions in Anthropic's forward deployed engineering (FDE) playbook for agents, and it resembles a product requirement document. It has seven areas of coverage:

- Business problem and impact
- Current-state workflow
- Proposed agent scope
- Guardrails and human review
- Evaluation and success criteria
- Security and governance
- Roles, risks, and timeline